The Claude Cowork capability is the permission that an admin on Claude Enterprise includes in a custom role to give a group access to Claude Cowork, the product for delegating multi-step tasks to Claude. The admin creates custom roles with this capability and assigns them to groups. Built-in roles behave differently: anyone on a built-in role gets Cowork whenever it is on for the whole organization. If Cowork is currently off org-wide, it should remain off until users have been migrated to custom roles.